**Q: My retail bot asks "what's your order number?" every time. If I have it fetch the orders itself after login, that's one turn fewer and a smaller bill. Sound right?**

Anthropic tested that edit, and it was cost-neutral. During the first tau2-bench retail search with the Claude API skill's `hillclimb` command (September 6, 2026), Claude Sonnet 5 at `low` effort was told to look up the customer's orders after login instead of asking for an order ID. The turn it freed became another lookup turn, so the bill didn't shrink.

The apparent quality gain faded as well. The edit scored 79.8% on two runs of the 57 held-out tasks, then 74.3% on three fresh runs. The search left it in as cost-neutral.